A vendor contract may contain a term that the legal team's playbook does not clearly address, leaving no obvious choice among Critical, High, Medium and Low. In that situation the user is asked to pick the bucket, and Claude offers to save the answer to `~/.claude/plugins/config/claude-for-legal/commercial-legal/CLAUDE.md`, the playbook file against which every severity rating is applied. This instruction closes the severity calibration in vendor-agreement-review, a commercial-legal plugin skill in the anthropics/claude-for-legal GitHub repository.